A nonprofit's treasurer keeps sending quarterly reports back because a section is missing or the figures are formatted differently from last quarter. He knows what a good report looks like, but that standard exists only in his head, not in the instructions he gave Claude. Anthropic's guide to creating Skills, dated November 19, 2025, lists a best practice for this case: define success criteria and include them in the skill, the set of custom instructions kept in a SKILL.md file.

For financial reports, the guide names four things to specify: required sections, formatting standards, validation checks and quality thresholds. The reason for placing the criteria in the instructions is so that Claude can self-check. The treasurer would write out each section he expects, his number format, the checks to run and the bar a report must meet.